**Q: Hi! I'm after the transcript and action items from one recorded Zoom meeting. Can the Zoom plugin for Claude get those, even when the recording has a passcode?**

Look at `get_recording_resource` on the plugin's main Zoom MCP server, whose verified scope is `cloud_recording:read:content`. It retrieves recording assets for a specific meeting, and per the plugin's tool reference its output includes resource families such as transcript timelines, summaries, next steps and play URLs.

You must supply `meetingId`, a meeting UUID or recording-capable identifier. Two optional strings cover passcodes: `raw_passcode` takes a plaintext passcode and `encode_passcode` takes an encoded one. The other optional parameters are `types` (a resource type selector), `clip_num` (a clip number or segment selector) and `play_time` (a playback position).